Dynamic filtering is a feature of Claude's web fetch tool that keeps boilerplate out of the pages it fetches. Image resizing does a similar job for vision, bringing image inputs to the right size. Both lower the input tokens of a Claude API request. Anthropic measured input trimming on an earlier Claude model, with an issue-triage agent handling 20 real bug reports with screenshots and a longer variant of that job. With prompt caching on, image resizing and tool search reduced the cost of both runs further.